A team that wants Claude to look at metrics, logs, and monitors while it helps debug a problem in a channel can connect Datadog to Claude Tag. Once connected, those queries are available wherever the connector is turned on. No person's Datadog credential is involved, because Claude uses its own. The feature that provides this is the Claude Tag Datadog connector, added under Organization settings > Claude Tag > Claude's connectors.